Group 5 of the onboarding interview in Anthropic's Claude for Manufacturing plugin deals with vocabulary. It records the plant's own word for each of the six join keys and for its organizational units, such as job, work order or traveler, and cell, line or work center. The plant's words are the ones displayed. If a plant word collides with a build term, both are recorded. "Work order" always collides, because maintenance systems also call their repair tickets work orders.